The entity-compliance skill in the corporate-legal plugin (`anthropics/claude-for-legal`) tells non-lawyers who need an attorney, solicitor, barrister or other authorised legal professional to contact the professional regulator for a referral service. It names the state bar in the US, the SRA or Bar Standards Board in England & Wales, and the Law Society in Scotland, Northern Ireland, Ireland, Canada or Australia. Elsewhere, it points to the jurisdiction's equivalent body.